`anthropic-ratelimit-requests-limit`, `anthropic-ratelimit-requests-remaining` and `anthropic-ratelimit-requests-reset` are Claude API response headers that track requests rather than tokens. The first gives the most requests permitted within any rate limit period. The second counts the requests still available before rate limiting begins. The third is a timestamp in RFC 3339 format marking when the request rate limit is fully replenished.